On patchy site Wi-Fi, a construction estimating app keeps losing its connection to a running Claude agent. The developer wants to pick the job up again and is unsure what to fetch first.

For a Claude Managed Agents session in the C# SDK (beta, under `client.Beta`), the order is new stream first, session status second, event history third:

```csharp
var events = client.Beta.Sessions.Events;
using var stream = await events.WithRawResponse.StreamStreaming(session.ID);
var status = (await client.Beta.Sessions.Retrieve(session.ID)).Status;
var history = (await events.List(session.ID)).Paginate();
```

A stream delivers only later events, so it is opened before anything else is read, and the history supplies what happened earlier. `WithRawResponse` matters because plain `StreamStreaming` doesn't connect until the client starts reading it. The status and history then tell the app whether to stop or to answer waiting calls and keep reading.